# Worked example: a Rust setup tool that lists models and uploads a report

This walkthrough builds a small tool with the Anthropic Rust SDK (beta). The tool prints every model ID from the Claude API and uploads a PDF for later use in a message.

A ten-minute wait, which is the SDK's default request timeout, is too long for an interactive tool. The client is therefore built with a one-minute limit that applies to all of its requests:

```rust
let client = ClientBuilder::from_env()
    .timeout(Duration::from_mins(1))
    .build()?;
```

Listing comes next. A list method hands back a single page, so a tool that wants the complete set adds `auto_pager()`. The SDK then requests further pages whenever they are needed, and the loop sees one item at a time:

```rust
let mut models = client.models().list(ModelListParams::new()).auto_pager();
while let Some(model) = models.try_next().await? {
    println!("{}", model.id);
}
```

The report lives on disk, so `Upload::from_path` is the constructor to use, and it must be awaited. After `client.files().upload()` sends the file, the returned ID becomes a document block that a message can carry:

```rust
let upload = Upload::from_path("report.pdf")
    .await?
    .content_type("application/pdf");
let file = client.files().upload(upload).await?;
let document = DocumentBlockParam::from_file_id(&file.id);
```

Had the content been in memory, only the first statement would change. `Upload::from_bytes` takes the data and a file name, with no `.await`:

```rust
let upload = Upload::from_bytes("Crabs walk sideways.", "notes.txt").content_type("text/plain");
```

Should one message call need a tighter limit later, chaining `.timeout(Duration::from_secs(20))` onto `create(params)` before `.await` sets it for that request alone.